**Our maintenance work is totally reactive. Alerts go off overnight and tickets pile up. What would change if we followed Anthropic's approach?**

In Stage 6 (Maintain) of Anthropic's AI-native SDLC playbook (August 2026), a person no longer has to start the work. A trigger invokes Claude with nobody in the invocation path; it can be a control-band breach (a monitored metric leaving its expected range), a ticket, a channel message, or a schedule. Claude diagnoses the problem, acts only through gated routes, and writes what it finds as intent.md, the planning file that re-enters the pipeline and goes through the earlier stages. People still triage and review that work. The playbook contrasts this with traditional maintenance, where an alert that fires at 3 a.m. can be missed and a ticket can sit in the backlog until someone picks it up.